Whether a bad profile name stops an Anthropic CLI (`ant`) command on version 2.17.0 or later depends on what else is exported. If neither `ANTHROPIC_API_KEY` nor `ANTHROPIC_AUTH_TOKEN` is set, selecting a saved Claude API login that isn't there produces an error. If one of the two is set, no such error is raised. This rule covers a nonexistent profile named through the `ANTHROPIC_PROFILE` environment variable.